The `defer_loading` setting decides whether a tool in the `tools` array is offered at the start of a Claude Messages API conversation that uses mid-conversation tool changes (beta). A tool declared with `defer_loading: true` stays withheld from the model until a `tool_addition` block, placed in a `role: "system"` message, surfaces it. Every other declared tool is offered from the beginning of the conversation.